# Troubleshooting Claude Managed Agents: rejected agent requests and refused sessions

These entries cover agents, the versioned configurations of Claude Managed Agents (beta). On Amazon Bedrock some behavior works differently.

**Symptom: a 400 error after adding `inference_geo` to the `model` object.**
The field pins the geography of inference, and this error is what the API returns when the selected model doesn't support it. Choose a model that does, or drop the field.

**Symptom: a geo-pinned agent that used to work can't start sessions, and a running session won't take another turn.**
Compare the pin with the workspace's `allowed_inference_geos` list. Validation against that list is not a one-time event: it happens as the pin is set, again at session creation, and then on every turn. Once the list no longer permits the pinned value, both new sessions and further turns are blocked, even though the pin was acceptable originally. Workspaces count on this for compliance and data residency.

**Symptom: a 409 error on update.**
The `version` in the request differs from the agent's current version. Sending values that already equal the stored ones does not avoid the error. Reread the agent, then retry.

**Symptom: an updated value was overwritten and no error appeared.**
Updates sent without `version` apply unconditionally. When two of them concurrently set one field or one `metadata` key, the later value stays and neither caller is told.

**Symptom: a 429 error on update.**
A request can fail this way when the agent receives too many writes at the same time.

**Symptom: every update to one agent is rejected.**
Check whether the agent has been archived, since the API refuses updates to archived agents.

**Symptom: unsure whether unsent fields were erased.**
Top-level fields left out of an update keep their values. A new version is generated when the configuration changes.